`@anthropic-ai/bedrock-sdk` is the npm package of the Anthropic TypeScript SDK for Amazon Bedrock. For use with the `bedrock-runtime` endpoint, it is installed at major version 0:

```bash
npm install @anthropic-ai/bedrock-sdk@0
```

The `@0` suffix holds the package on the last major version before API version `2026-10-21`. That matters for Claude models numbered 4.6 or lower, which don't support `2026-10-21` on Bedrock.